The Semrush plugin for Claude is used in natural language. Its Claude marketplace listing puts it this way: "All in natural language: ask a question, get a structured answer built on real data." The statement follows the plugin's list of uses, which includes targeting keywords, auditing domains and tracking competitor performance, so it applies to each of those tasks.